A parking-garage operator's pricing assistant calls two models through Amazon Bedrock's `bedrock-runtime` endpoint: Claude Opus 5.6 for forecasts and Claude Haiku 4.5 for quick questions. After the developer turned on live status lines everywhere, the forecasts worked, while the quick questions came back with 400 errors.

The status lines are thinking titles, a Messages API beta that needs a streamed request, `thinking.display` set to `"titles"`, and the `thinking-display-titles-2026-12-01` header. On `bedrock-runtime`, Claude 4.6 and earlier models might reject that header with a 400 error. Claude Haiku 4.5 belongs to that group.

When the rejection happens, omit the header from those requests and use another `thinking.display` value. Change both together, because `"titles"` without the beta header also returns a 400 error. The Claude Opus 5.6 requests can keep their titles.